Only a user building a non-meeting custom session product should be sent to the Zoom Video SDK when asking for a custom web video interface. For a custom interface around a real Zoom meeting, the Zoom plugin for Claude points first to `meeting-sdk/web/component-view/SKILL.md`, its Meeting SDK web Component View skill, and secondly to `oauth/SKILL.md`, its OAuth skill, for supporting auth guidance. This routing is set out in the plugin's use-case guide "Custom Meeting UI (Web)".